**Q: Can someone walk me through what actually goes back and forth when Claude needs two tools? A concrete case would help.**

Take an application on the Claude API that has two tools, `get_current_datetime` and `add_duration_to_datetime`, and a user who asks "What day is 103 days from today?"

1. Claude replies with a tool use block, which is a request to run a tool, naming `get_current_datetime`.
2. Your server executes that function and sends Claude the result.
3. Knowing today's date is not enough, so Claude asks for `add_duration_to_datetime`.
4. Your server executes it and returns that result as well.
5. Claude has what it needs and gives the final answer.

The order matters because the 103 days can only be added once the current date is known.